# Model IDs and the `not_found_error` on the Claude API

Every message request to the Claude API names a model by its ID, the string in the `model` parameter. When the API cannot resolve that string for the caller, it responds with HTTP 404 and the error type `not_found_error`. Four causes lead to this status. The ID may contain a typo, as when `claude-sonnet-4.6` is written with a dot where the correct form is `claude-sonnet-4-6`. The ID may belong to a retired model. The model may exist without being available to the caller's organization. Finally, the model may be fine and the API endpoint itself invalid.

The third cause surprises many developers, who expect missing access to produce 403 Forbidden. Status codes for access gaps follow a different pattern: an unavailable model is normally a 404, and a beta header the organization is not enabled for is a 400.

A caller also cannot tell a nonexistent model from an unavailable one by reading the response. Both produce `not_found_error` with a message beginning `model: <id>`. The API does not disclose a model's existence to callers who cannot use it, so an application should not report "this model does not exist" on the strength of a 404 alone.

The reliable check is a separate call:

```
GET /v1/models
```

The result shows the models the organization can use. If the intended model is listed, compare the ID in the failing request character by character with the exact ID in the models documentation. Aliases, for example `claude-opus-5-6`, are also valid values for `model`.